# How to set up includes for a Zoom Video SDK Windows project

The partner-built Zoom plugin in the GitHub repository anthropics/knowledge-work-plugins is a Claude plugin for planning, building and debugging Zoom integrations. Its API reference for the Zoom Video SDK for Windows lists the headers that a C++ project uses.

**Step 1. Include the entry-point headers.** `zoom_video_sdk_api.h` declares `CreateZoomVideoSDKObj` and `DestroyZoomVideoSDKObj`. The first returns a pointer to `IZoomVideoSDK`, the singleton entry point, which is declared in `zoom_video_sdk_interface.h`. `IZoomVideoSDKDelegate` comes from `zoom_video_sdk_delegate_interface.h`.

**Step 2. Add the definition headers.** Structures and enums are in `zoom_video_sdk_def.h`, platform definitions are in `zoom_video_sdk_platform.h`, and raw data types are in `zoom_sdk_raw_data_def.h`. That last name starts with `zoom_sdk_` and has no `video` in it.

**Step 3. Add the message interfaces.** `zoom_video_sdk_chat_message_interface.h` and `zoom_video_sdk_session_info_interface.h` are included by bare file name, with no `helpers/` prefix.

**Step 4. Bring in the namespace.** Either write `using namespace ZOOM_VIDEO_SDK_NAMESPACE;` or use the macro `USING_ZOOM_VIDEO_SDK_NAMESPACE`.

```cpp
// Core headers
#include "zoom_video_sdk_api.h"
#include "zoom_video_sdk_interface.h"
#include "zoom_video_sdk_delegate_interface.h"
#include "zoom_video_sdk_def.h"
#include "zoom_video_sdk_platform.h"
#include "zoom_sdk_raw_data_def.h"

// Message interfaces
#include "zoom_video_sdk_chat_message_interface.h"
#include "zoom_video_sdk_session_info_interface.h"

// Namespace
using namespace ZOOM_VIDEO_SDK_NAMESPACE;
```

The helper headers for audio, video, chat and other features form a separate group under the `helpers/` folder.